**Questions an AWS administrator asks about Claude in Amazon Bedrock**

*Which permission goes with which authentication path on the `bedrock-mantle` endpoint?*
Each of the three paths has its own grant.

| Path | What the administrator grants |
| --- | --- |
| Bedrock service role (recommended) | `iam:PassRole` for developers, on the service role ARN |
| IAM assumed role | `bedrock-mantle:CreateInference` on the allowed model ARNs only |
| Bearer token (least preferred) | `bedrock-mantle:CallWithBearerToken` and `bedrock-mantle:CreateInference` |

*What else does an assumed role need?*
Besides the permissions policy, it needs a trust policy that names the identity provider, which may be SAML, OIDC or AWS Identity Center. The role is scoped to the Claude models in use.

*Whose permissions does a bearer token carry?*
That depends on its type. A short-term token has those of the IAM identity that generated it. A long-term token has those of the IAM user it belongs to. The two bearer token permissions go on that identity.

*Where do developers obtain tokens?*
They can create either type in the Amazon Bedrock console. For short-term tokens, AWS also supplies token generator libraries.

*How does a token reach the endpoint?*
Developers who use the Anthropic client SDK set `AWS_BEARER_TOKEN_BEDROCK` in the environment. Those who write direct HTTP requests use the `x-api-key` header or `Authorization: Bearer <token>` and do not sign the request.